**What lifetime does `NewCacheControlEphemeralParam()` give?**

*It takes no arguments, and I had it in my head that Claude's prompt cache lasts an hour.*

Five minutes. In the Claude Go SDK, `anthropic.NewCacheControlEphemeralParam()` builds a prompt cache marker with the default TTL (time to live), which is 5 minutes. You attach it to a system block like this:

```go
System: []anthropic.TextBlockParam{{
    Text:         longSystemPrompt,
    CacheControl: anthropic.NewCacheControlEphemeralParam(),
}},
```

The hour you remember is a separate option that you have to request. For that, replace the constructor call with the struct literal `anthropic.CacheControlEphemeralParam{TTL: anthropic.CacheControlEphemeralTTLTTL1h}`. On the last system block, either marker caches the tools and the system prompt together.